An agent for a hotel front desk leaned on hand-written reply openings in three places: picking a department for each guest message, skipping greetings, and restating house rules during long shifts. Those openings are prefills, and Claude 4.6 and later models, plus Claude Mythos Preview, return a 400 error when one is the last assistant turn.

Tools on the Claude API can take over each job. For routing, the developer defines a tool with an enum field containing the valid labels, say housekeeping, maintenance and concierge. For greetings, tool calling is one of the ways to avoid introductory text. For the house rules, an agentic system can hydrate context through tools: it exposes, or encourages Claude to use, a tool that contains the rules, triggered by a heuristic such as the number of turns so far.